# Meeting minutes: request to wrap the facilities MCP server

**Subject.** The facilities group asked for its MCP server to be served by our Claude Managed Agents (beta) self-hosted sandbox worker. In that arrangement the Python SDK worker calls the server from inside our network, and each server tool is declared on the agent as a custom tool.

**Item 1: ownership.** Priya asked who runs the server. A contractor hosts it, and nobody present had reviewed it. She noted that a wrapped tool's results, name, and description all enter the model's context as untrusted input and can sway how the agent uses other tools, `bash` on the worker host included. Only servers we operate or trust should be wrapped.
*Decision:* no wrapping until facilities takes over operation or a review establishes trust.

**Item 2: room in the agent.** The agent has the built-in toolset and 180 wrapped tools. Tomás counted the toolset as one entry and each wrapped tool as one more, giving 181 of the 256 allowed in `tools`. That leaves 75, and the server lists 90.
*Decision:* facilities will submit a shorter list.

**Item 3: schemas.** Two samples failed inspection. One had `$ref` three levels down, and reference keywords are rejected at any depth. The other had `anyOf` at the root, and `oneOf`, `anyOf`, and `allOf` are rejected at the top level.
*Action:* the server authors will rework both.

**Item 4: property names.** `floor.number` raised a question. It is valid, since property names in `input_schema` allow letters, digits, underscores, dots, and hyphens. A 71-character property name is over the limit of 64.
*Action:* shorten it.